Request logs for a wedding speech helper show twice as many Claude calls as there are users clicking Generate. Its C# code loops over the streamed events to display the speech, then calls `.Aggregate()` to get a copy for the user's saved drafts.

The Claude API C# SDK sends a new request on every pass over a stream from `client.Messages.CreateStreaming(parameters)`. The loop is one pass and `.Aggregate()`, which builds the final `Message`, is a second, so each click produces two requests. One pass can do both jobs when an aggregator collects the events along the way:

```csharp
var aggregator = new MessageContentAggregator();
await foreach (RawMessageStreamEvent streamEvent in client.Messages.CreateStreaming(parameters).CollectAsync(aggregator))
{
    // display the event
}
Message message = aggregator.Message();
```

The `.Aggregate()` call is then removed, and the saved draft comes from `message`.